`videoSDKJWT`, `sessionName` and `userName` are the three values that must be present in a basic Zoom UI Toolkit config, according to the UI Toolkit runbook in the partner-built Zoom plugin for Claude (anthropics/knowledge-work-plugins). The UI Toolkit is a low-code prebuilt Video SDK UI. In the same step, the runbook tells developers to verify that the features they have enabled match the UI behavior they expect.